A live app in a Claude chat that ignores a user's input calls first for a look at the internet connection, then a page refresh or a restart of Claude Desktop, and finally disconnecting and reconnecting the connector if nothing else helped. An app that never shows up is a different problem: confirm the connector is both connected and enabled for that conversation, and try asking something it handles in a new one. These are the fixes for Claude's interactive connectors.